An empty findings list makes the developer of a library-catalog assistant uneasy. After two days of replaying captured chats against Claude Sonnet 5.5 on the Claude API, there is nothing to fix, and it feels like a wasted review.

Preserved thinking checks each replayed `thinking` block against the `system` prompt, `tools` and messages that came before it. An integration that changes nothing already sent, even indirectly, never notices the check, so a clean result is entirely possible.

"No changes recommended" is a successful outcome when two things are true of the captured slice: it replayed thinking on most turns, and no thinking was dropped. The first condition is the slice's replayed-thinking coverage, which belongs in the baseline next to the share of conversations with a break. With both conditions met, the report states the result plainly.